Staff at a wine shop print the tasting cards that Claude Fable 5.1 writes for new arrivals. The text now fills each card as one block of long sentences, denser than what Claude Fable 5 used to produce.

In some cases Claude Fable 5.1's prose is denser than Claude Fable 5's, with longer sentences and fewer paragraph breaks, although it has few stock phrases and little unexplained jargon. An instruction aimed at mannered prose, meaning metaphor and flourish in place of direct statement, helps. The short version tends to work:

```text
Please remove all mannered prose.
```

The preferred place for it is a user message, so the developer can add the sentence to the message that carries the bottle's details. The system prompt is the alternative location. A longer version that defines mannered prose with examples is also available.